`safety_flagged` is a required boolean in the downtime record of Anthropic's claude-for-manufacturing plugin. According to the plugin's downtime record contract, its absence blocks in `daily-production-report`: the missing flag is treated as unknown and stated as unknown, never as false. Its companion field `safety_reason` is handled more lightly in one case. When `safety_reason` is absent on a version 2 record, the report only degrades, showing the flag and saying that no reason was recorded.